Autocomplete shows nothing when Tomasz, a logistics developer, tries to read the arguments of a shipment-tracking tool that an external server gives his agent. He has searched the TypeScript Agent SDK's type definitions for a field like a tracking number and suspects his install is broken.

The install is fine. Arguments for MCP (Model Context Protocol) tools are typed as `McpInput`, which is deliberately an open object:

```typescript
type McpInput = {
  [k: string]: unknown;
};
```

Each MCP server defines its own parameters, so `McpInput` puts no constraint on field names or on values. The fields that a particular tool accepts are found in that server's own tool schema, and that is where Tomasz should look. Since every value is `unknown`, his TypeScript code has to narrow a field, for example with a `typeof` check, before treating it as a string or number.